With `session.usage`, Claude Managed Agents (beta) pushes a session's totals to you. The event is available in two places: on the session stream and in the event history. Its content is a cumulative snapshot consisting of the `usage` object (token counts, server tool use, active time and list cost) plus the session's `budget` if the session has one. These are the same totals you get by fetching the session object, so polling the session for them is unnecessary.